**Two engineers discuss who refreshes the token**

Priya and Tomás are building a sandbox in which an agent uses the Anthropic SDK for one customer under Linked billing (Claude Platform OAuth, a Beta Service).

**Tomás:** The SDK can refresh tokens itself. Why not let it?

**Priya:** It does that when the `user_oauth` profile has a `client_id`, and then it expects a refresh token in the file. A sandbox must never hold the refresh token, so we leave `client_id` out of `configs/customer.json`:

```json
{"version": "1.0", "authentication": {"type": "user_oauth"}}
```

**Tomás:** Then who refreshes?

**Priya:** Our back end. It sends the sandbox each new access token, and only for the customer that sandbox serves. The token lands in `credentials/customer.json`, in a folder next to `configs`:

```json
{"type": "oauth_token", "access_token": "sk-ant-oat01-...", "expires_at": 1793635200}
```

**Tomás:** Is that number a duration?

**Priya:** No, `expires_at` is the moment the token expires, in Unix seconds.

**Tomás:** Could we batch the file updates and write them later?

**Priya:** The file is written before the agent starts and again right after every refresh. A few minutes after a refresh, the previous access token gets `401 authentication_error`, so a late write leaves the agent with a dead token.

**Tomás:** And each write means restarting the agent?

**Priya:** It doesn't. The SDK picks up the new token while running. One more thing before we build this: section 4.1(b) of the Linked Billing Beta Terms has to be read first, and questions about it go to our Anthropic account team.